**Q: The replies from `ncr-writeup` are really long. Couldn't it just save the report to a file and give me a link?**

The Claude for Manufacturing skill rules that out. Every document `ncr-writeup` produces, including the nonconformance report, must be printed in full in the reply, because a document that exists only on disk has been neither seen nor checked. An extra copy may be saved as Word or Excel, never as `.txt`, but a file cannot replace the reply.

Two related rules apply. A record handed to another skill is saved and summarised, never pasted as raw YAML. The name on an approval is asked for and never taken from the account.